**How long does a transcript stick around after an async tools session in Claude Managed Agents? I'm hunting for an expiry time and not finding one.**

A transcript persists until you delete it. Sessions in Claude Managed Agents are stateful resources, and that includes sessions created with async tools, the beta feature that lets the agent carry on working and replying while its tool calls run. Plan on removing transcripts yourself once you no longer want them.

The feature's status for zero data retention (ZDR) is "Not eligible." One case is exempt from that status: self-hosted Managed Agents under Legacy ZDR. In any other setup, treat async tools sessions as outside ZDR.